**Q: My new run of the single-agent-loop-kit support-desk example has nineteen tasks and the recorded one has twelve. How do I compare like with like?**

Add `--skip-tag break-check` to your `compare.py` command. The eval tasks t13 to t19 carry the tag `break-check` and were added after the 2026-10-08 example run, so skipping that tag leaves t01 to t12, the same twelve tasks on which the recorded run was scored.

For reference, this is how `anthropics/single-agent-loop-kit` invokes the script for the recorded run, from `examples/support-desk`:

```bash
python3 ../../skill/scripts/compare.py example-run/results baseline v1
```

The option is only a matter of matching task sets when a newer run is set against the older one.